`checkout` in the anthropics/commerce-agents reference agents renders the cart, using `enrich_checkout` in `shopping_agent/enrichment.py`, and the host completes it. It does not charge the shopper or place an order, and nothing else in the shopping or merchant interface does either. Post-purchase care is made up of reads, and there is no cancel or refund tool.